# Choosing how to produce a BitmapSource for Zoom Video SDK frames

The Zoom plugin's UI Integration Guide for the Video SDK on Windows, found in Anthropic's knowledge-work-plugins repository, ties this decision to the UI framework.

**Building in WinForms?** No choice is needed. Frames are `System.Drawing.Bitmap` objects and go into `PictureBox.Image` without an extra step.

**Building in WPF?** Frames are shown through `Image.Source` as `System.Windows.Media.Imaging.BitmapSource`, so each Bitmap has to be converted. The guide gives two routes.

*The PNG stream route* is the method `ConvertBitmapToBitmapSource` in `ZoomSDKInterop.cs`. Given a null bitmap, it returns null. Otherwise it writes the Bitmap as PNG to a `MemoryStream` named `memory`, sets `Position` back to 0 and loads it:

```csharp
var bitmapImage = new BitmapImage();
bitmapImage.BeginInit();
bitmapImage.StreamSource = memory;
bitmapImage.CacheOption = BitmapCacheOption.OnLoad;
bitmapImage.EndInit();
bitmapImage.Freeze();
```

*The WriteableBitmap route* is the one the guide offers for better performance. It involves an `unsafe` block and pointer arithmetic. The code creates `new WriteableBitmap(width, height, 96, 96, PixelFormats.Bgr24, null)`, calls `Lock()`, and writes pixels using `BackBuffer` and `BackBufferStride`. It then calls `AddDirtyRect(new Int32Rect(0, 0, width, height))`, `Unlock()` and `Freeze()`.

Taking this second route means handling the byte layout yourself. In `Bgr24`, every pixel is 3 bytes located at `backBuffer + y * stride + x * 3`, where `backBuffer` comes from `BackBuffer` and `stride` from `BackBufferStride`. Blue is stored first, green second and red third. The guide demonstrates the layout with `CreateErrorBitmapSource`, which writes 0, 0, 255 to each pixel and so yields an all-red image.